**MCP servers extend the reach of a Claude Agent SDK agent**

MCP (Model Context Protocol) servers connect an agent built with the Claude Agent SDK to external systems that its existing tools don't touch. Without them, the agent is confined to whatever those tools can reach. A web search agent can only search the internet, and an agent that works through a filesystem can only interact with its own filesystem. Once MCP servers are connected, that constraint is lifted, and the agent can work with systems such as databases, APIs and other specialized services.